Before spending time answering setup questions, a general counsel asks what the tool will keep track of and whether a hasty answer locks him in. The privacy-legal plugin (anthropics/claude-for-legal) covers both points in the orientation that its cold-start-interview skill has Claude give once the user has picked quick or full setup.

According to that orientation, the plugin maintains three things: a practice profile (the data processing agreement, or DPA, playbook, the house style for privacy impact assessments, or PIAs, and the regulatory footprint), a processing-activity register, and per-activity PIAs and DPA reviews. The interview learns how the user works and writes it into a plain-text file that the plugin reads from every time.

On his second question the orientation is direct: "Everything you answer can be changed later."